**Annotated listing: a Python host program that claims sessions and starts containers**

For self-hosted sandboxes in Claude Managed Agents (beta), your own code can claim work in place of `ant beta:worker poll --on-work`. The SDK poller watches the queue and gives you each claimed session, and starting the sandbox is up to you. This listing uses the Python SDK; TypeScript offers `new WorkPoller()` and Go offers `environments.NewWorkPoller()`.

```python
import asyncio
import os
from anthropic import AsyncAnthropic

SANDBOX_ENV = (                                             # (A)
    "ANTHROPIC_ENVIRONMENT_ID",
    "ANTHROPIC_WORK_ID",
    "ANTHROPIC_SESSION_ID",
    "ANTHROPIC_WORK_SECRET",
    "ANTHROPIC_BASE_URL",
)

async def main() -> None:
    key = os.environ["ANTHROPIC_ENVIRONMENT_KEY"]           # (B)
    async with AsyncAnthropic(auth_token=key) as client:
        async for work in client.beta.environments.work.poller(
            environment_id=os.environ["ANTHROPIC_ENVIRONMENT_ID"],
            environment_key=key,
            auto_stop=False,                                # (C)
        ):
            env = os.environ | {                            # (D)
                "ANTHROPIC_WORK_ID": work.id,
                "ANTHROPIC_SESSION_ID": work.data.id,
                "ANTHROPIC_WORK_SECRET": work.secret or "",
            }
            forward = [a for name in SANDBOX_ENV for a in ("-e", name)]
            launcher = await asyncio.create_subprocess_exec(  # (E)
                "docker", "run", "--rm", "--detach", *forward, "your-image", env=env
            )
            await launcher.wait()

asyncio.run(main())
```

**(A)** These five names are the complete set forwarded into the sandbox. `ANTHROPIC_BASE_URL` is forwarded only when it is set on the host. The environment key and your API key are absent and must stay absent.

**(B)** The environment key appears twice on the host, as `auth_token` for `AsyncAnthropic` and as `environment_key` for the poller. It never goes into a launched sandbox.

**(C)** The launched sandbox owns the stop call, so the poller's `auto_stop` is `False`.

**(D)** Three values come from the claimed work item: its ID, the session ID at `work.data.id`, and the secret that Anthropic issues for that session. The worker inside authenticates with the secret.

**(E)** Any sandbox launcher of your own can replace `docker run`, provided it forwards the same five variables and not the whole host environment.